A designer's small settings-page change comes to the privacy team, and the program manager suspects a full assessment would be overkill. She still wants something to point to if a colleague later asks why none was done.

The pia-generation skill in Anthropic's claude-for-legal privacy-legal plugin provides for this outcome in Step 0, where it checks whether a Privacy Impact Assessment (PIA) is needed. Two conditions must both hold: no statutory trigger applies, and the house trigger, the team's own criteria in the plugin's config CLAUDE.md, isn't met either. Then the skill has Claude say: "Doesn't look like this needs a PIA. Here's a one-paragraph note for the file explaining why, in case anyone asks."

She receives a short paragraph of reasoning in place of the full document, and that paragraph is the record of the decision.